**Q: Is the "time matters" nudge a good trade on deep scientific reasoning?**

On Anthropic's 70 research-level physics problems (September 24, 2026) it bought little. Claude Opus 5.5 made four attempts each, with Python, a shell and a file editor in an offline sandbox and no search tools. The nudge was a sentence beginning "Time matters here" plus an elapsed-time clock such as `[elapsed 252s]`.

The single agent lost 3.0 points of score for 7% less time and 4% lower cost on the typical (median) problem. Average time fell 14%, but all of that came from one problem. For the team, a lead agent able to start helpers, typical time changed by 3% or less and the score showed no clear change.